The Customer.io connector authenticates with OAuth, so the user's Customer.io password never passes through Claude. At the time of connecting, the user signs in and makes three choices: which accounts to connect, which workspaces to connect, and which permission scopes to grant. The connector is listed in the Claude marketplace.